List project collaborators, the Claude Compliance API endpoint that returns a project's active role assignments, can be called from a shell with curl. The command puts the project ID from `$PROJECT_ID` into the URL, sends the `anthropic-version` header with the value `2026-10-21`, and passes the key from `$ANTHROPIC_COMPLIANCE_API_KEY` as a bearer token:

```bash
curl https://api.anthropic.com/v1/compliance/apps/projects/$PROJECT_ID/collaborators \
    -H 'anthropic-version: 2026-10-21' \
    -H "Authorization: Bearer $ANTHROPIC_COMPLIANCE_API_KEY"
```